A furniture-assembly helper on the Claude API lets Claude reason about which parts a customer has mixed up. Its developer wants that reasoning reused cheaply on later messages and tries to attach a cache marker straight onto it.

The reasoning comes back as a thinking block, and a thinking block can't have `cache_control`, the field that sets a prompt cache breakpoint. The marker belongs on later content, such as the customer's next message or a tool result. The thinking block is then cached as part of the content that comes before that breakpoint.

One effect shows up in usage. Each time the cached thinking blocks are read, they count as input tokens, even though the developer doesn't see their text again. A cost estimate for the helper should include them in the input count.